**Choosing a Claude model and configuring MCP servers for `query()`**

Left alone, a TypeScript Agent SDK `query()` call takes its model default from the CLI and has an empty record, `{}`, for MCP server configurations in its options. Picking a different model means passing an alias or a full model name as a string in `model`. Configuring MCP servers means passing a record keyed by name, each value an `McpServerConfig` object, in `mcpServers`. The snippet assumes `alias` and `searchServer` are defined elsewhere with those types.

```typescript
const options = { model: alias, mcpServers: { search: searchServer } };
```